**Is the helper's work kept anywhere?**

An operations lead named Ingrid looks after a server where her team runs a Claude Agent SDK application. The main conversation shows only short reports from the helper agents. A developer, assuming the rest is lost, has proposed copying each helper's working notes into the main chat.

Those helpers are subagents, separate agent instances whose intermediate tool calls and results stay in their own conversation. Their transcripts are stored in separate files and persist independently of the main conversation. The setting for Ingrid to know is `cleanupPeriodDays`, which is the cleanup period for these transcripts.

To make use of a transcript, the developer resumes the subagent: pass the original session ID as the `resume` option of `query()` and include the agent ID in the prompt. Each `query()` call starts a new session by default, so the same session must be resumed to access the subagent's transcript.